**Q: Claude API PHP SDK: what does a middleware look like? Need one that sets the workspace header on every request.**

A middleware is a function that takes the PSR request and a `$next` callable, and returns the response from `$next($request)`. List it under `'middleware'` in the client's `requestOptions:`.

```php
use Anthropic\Client;
use Psr\Http\Message\RequestInterface;
use Psr\Http\Message\ResponseInterface;

$workspaceMiddleware = function (RequestInterface $request, callable $next): ResponseInterface {
    if (!$request->hasHeader('anthropic-workspace-id')) {
        $request = $request->withHeader('anthropic-workspace-id', 'wrkspc_...');
    }

    return $next($request);
};

$client = new Client(requestOptions: ['middleware' => [$workspaceMiddleware]]);
```

The `hasHeader()` check means that `anthropic-workspace-id` is added only when the request doesn't already carry it. Replace `wrkspc_...` with your workspace ID. This setup is meant for an API key that isn't scoped to one workspace.